**Q: My MultiVI model finished training. How do I get clusters that reflect both the RNA and the ATAC signal?**

Cluster on the joint latent representation that MultiVI learns across the two modalities. The MultiVI reference in the scvi-tools skill of Anthropic's bio-research plugin retrieves it with `model.get_latent_representation()` and stores it in the MuData object as `mdata.obsm["X_MultiVI"]`. Scanpy (`sc`) then computes neighbors on that representation through `use_rep="X_MultiVI"`, runs UMAP, and finds Leiden clusters at `resolution=1.0`. The last line plots the UMAP colored by cluster and by batch.

```python
latent = model.get_latent_representation()
mdata.obsm["X_MultiVI"] = latent

sc.pp.neighbors(mdata, use_rep="X_MultiVI")
sc.tl.umap(mdata)
sc.tl.leiden(mdata, resolution=1.0)

sc.pl.umap(mdata, color=['leiden', 'batch'], ncols=2)
```